**Flight search options available in Claude**

Some trips go one way and others are round trips. A traveler's dates may be flexible, several passengers may be flying together, and the preferred cabin class varies. Each of these cases is covered by one flight search connector in the Claude marketplace, whose listing says it supports "one-way/round-trip, flexible dates, multiple passengers, all cabin classes." The connector described this way is Kiwi.com.